Twelve skills, all read-only, cover keyword research for search engine optimization (SEO) and pay-per-click (PPC) work in one Claude marketplace plugin. Between them they discover keywords, analyze search intent and search engine results pages (SERPs), cluster topics, find content gaps, assess difficulty, prioritize, and review negatives. That description comes from the marketplace listing of Keyword Research Skills, the plugin made by Automations.app.